`build-report.mjs` and its `lib/` directory together form the full report viewer for evals built with the claude-api skill's `/claude-api build-eval` workflow. The pair totals about 1 MB. It isn't always on disk, so copying it into a committed eval directory is an option only when the files are present. The 15 KB lite builder, `build-report-lite.mjs`, is the other way to generate `report.html`.